# Design note: who applies an instruction in Claude Code

Two parties can act on an instruction in Claude Code. One is Claude, the model. The other is Claude Code, the harness that runs the model. Every instruction goes to one of them, and that determines whether it is guaranteed.

A **non-deterministic** instruction is text that the user writes and the model reads. A prompt, the `CLAUDE.md` file of written instructions, and a skill all belong here. The model decides what to do with the text. It usually follows it, but no wording, however strong, turns that into a guarantee.

A **deterministic** instruction is something the user configures and the harness applies, so the outcome is not left to the model. Hooks, deny rules and managed settings are of this kind.

The question of what Claude should do can be answered in either form. On the side where Claude decides are the prompt, `CLAUDE.md`, and skills that Claude picks up by itself. On the configured side are hooks and the choice of which skills only the user can start. Skills therefore appear on both sides: a skill that Claude selects is a matter of its judgment, while restricting a skill to user starts is applied by the harness.

A guarantee may sound preferable, yet most of the time Claude should decide. Almost every guideline has exceptions. Claude has the actual code in front of it when the question arises, which usually puts it in a better position to judge whether a guideline fits than a rule written in advance.